Typing "find the customer follow-up email from last quarter" is enough to send Claude to the right app in Claude Cowork, as long as the relevant connector has been turned on. The same holds for a request like "Check what the team said in Slack about the launch". Plain wording works because connectors, the links between Claude and a user's apps, are meant to be referenced naturally in prompts.